An RBAC Role in the Claude API grants permissions, and these can be listed with a request to `GET /v1/organizations/rbac_roles/{rbac_role_id}/permissions`. The organization RBAC roles reference also defines an object type that stands for such a permission. It appears under the heading RBAC Role Permission, and the name of the object is `RBACRolePermission`.